**Q: I'm reading through `k12-lesson-differentiation` as a developer. Does the O6 alignment check also verify that the standard shows up on the student worksheets?**

Yes. In Anthropic's `k12-lesson-differentiation` skill, O6 confirms that the exact `shared.standard_code` string appears in the `eyebrow` of each of the three tier documents, in this format:

```
"[Grade] [Subject] · [standard_code]"
```

The point is that the standard is named on every tier, not only in the teacher plan, and any mismatch is fixed before the documents are made. As for the rest of the check's scope, content shared across documents is already guaranteed by `from_shared` blocks, so O6 aims at document-specific blocks and the prose of the plan.